**Q: My proposal changes how MCP is governed. Is a simple majority of Core Maintainers all it needs, like other SEPs?**

A: No. A Model Context Protocol Specification Enhancement Proposal (SEP) is accepted when more than half of the Core Maintainers vote in favor, but a proposal that amends governance also has to meet the stricter requirements of the governance amendment procedure. Amendments to the governance document itself follow that amendment procedure rather than the SEP process.

The SEP voting rules do not take anything away from Lead Maintainers either: they keep their existing authority, and as current Core Maintainers they are eligible to vote. If you are unsure which route applies, ask in the MCP Discord first.